Files that an agent produces for an outcome (a rubric-graded goal sent as `user.define_outcome`) land in a fixed place in Claude Managed Agents (beta), with one condition: the session must not be on a self-hosted sandbox, because those have no such directory. In the other case, a report, dataset or similar deliverable is written by the agent to `/mnt/session/outputs/`.